**`claudeCode.transcriptWidth` in the Claude Code VS Code extension**

`claudeCode.transcriptWidth` is a setting for the new look of Claude Code's VS Code extension, added in version 2.1.347 on December 14, 2026. It accepts narrow, medium or wide, and the new look began using more of a wide tab by default. The same release added a "Show older messages" button, which brings back earlier messages in reopened compacted sessions and in very long ones.